# How to Copy Dispatch Data into a Claude Project

Dispatch, the retired Claude Cowork beta for messaging Claude from a phone, left memory and chats on your computer. On Pro, Max, and Ultra plans you can copy them into a project. The copy option isn't offered to accounts with zero data retention or other compliance restrictions, or to organizations with the HIPAA configuration applied.

**Steps**

1. Go to the computer you used with Dispatch and open Claude Desktop.
2. Sign in to the same Claude account.
3. Open Settings > Desktop app and look for the card titled "Dispatch is going away."
4. Click "Copy to project." The card's other button, "Download files," saves the data as a zip file instead.

Both buttons remain in Settings > Desktop app for at least 30 days after your notice appears.

**What you get**

The copy creates a private project named "Claude Dispatch" and uploads the data from your computer to your Claude account. You don't have to have the new version of projects beforehand. Copying switches it on for you, and that can take a few minutes.

Your preferences, your ongoing work, and the notes Claude kept are placed in both the project's memory and its Library. The exception is any note larger than 100 KB, which is stored in the Library alone.

Your chat history arrives in the Library as a file that Claude can read, which lets you pick up where you stopped. A very long chat keeps only its newest messages: up to 20 MiB with a copy, compared with up to 64 MiB with a download.